**Trimming our request payload. We define no tools of our own, so can I delete `tools` from a call that uses the Excel Agent Skill?**

Keep it. Agent Skills require code execution, and the `tools` array is where a Claude Messages API request switches code execution on. Naming a Skill under `container` covers only half of the setup. The entry you need has two fields: a versioned `type` and the name `code_execution`. In the Python SDK, the two arguments go together:

```python
container={
    "skills": [{"type": "anthropic", "skill_id": "xlsx", "version": "latest"}]
},
tools=[{"type": "code_execution_20260521", "name": "code_execution"}],
```

The requirement applies to each pre-built Skill (`pptx`, `xlsx`, `docx`, `pdf`), because the code execution tool is what runs a Skill's code. Any current version of that tool qualifies.